To see a plan before any Google Drive file is moved, write that requirement into the request: ask for the proposed folder structure and the uncertain files first, and say that you will review them. The same request can name the places to scan (Downloads, Shared with me, the root level), the basis for new folders (project, file type or year), and ask for doubtful files or deletion candidates to be flagged. The Claude in Chrome browser extension takes this kind of prompt and carries it out in Drive.